**Reference card: where each 2024 Claude Platform setting lived**

Claude Platform features released in 2024 were turned on or inspected in different places. Sorting them by location prevents putting a value in the wrong one.

**In a request header.** Claude Sonnet 3.5 outputs of up to 8,192 tokens were unlocked this way, starting July 15, 2024:

```
anthropic-beta: max-tokens-3-5-sonnet-2024-07-15
```

The header applied to that model, and only for a limited period. The feature exited beta on August 19, 2024, after which the header was unnecessary.

**In the SDK instantiation.** Browser use of the Claude SDK, supported from August 22, 2024, was enabled with an option passed where the client is created:

```
dangerouslyAllowBrowser: true
```

**In the API's responses.** The counterpart to that option came from Anthropic's side. As of August 22, 2024, the Claude API returned CORS (cross-origin resource sharing) headers in its responses, which is how browser support for the SDK was delivered.

**In Developer Console tabs, for viewing.** The Console is Anthropic's web interface for developers. Its June 27, 2024 update introduced the Usage, Cost, and Rate Limits tabs. A developer who wanted to know the current API rate limits looked at the last of the three.

**In Developer Console Workspaces, for organizing.** From September 10, 2024, Workspaces let a team gather API keys into groups and follow usage per project.

As a check, a developer asking "what are my limits right now?" needed the Rate Limits tab, while one asking "how much did project B use?" needed Workspaces.